**Decision guide: what a user is asked during `/plugin-dev:create-plugin`**

The plugin creation workflow in Anthropic's plugin-dev plugin instructs Claude to wait for the user at five key decision points while building a Claude Code plugin. Between them, Claude records progress with TodoWrite, brings in skills through the Skill tool, relies on the agent-creator, plugin-validator and skill-reviewer agents, and uses plugin-dev's own patterns as its reference.

**Is the purpose right?** After Phase 1, confirm Claude's statement of what the plugin is for.

**Are these the right components?** After Phase 2, approve the component plan.

**Is the design settled?** After Phase 3, decide whether to proceed to implementation.

**Fix now or move on?** After Phase 6, the validation phase, either have the issues fixed or proceed.

**Ready for documentation?** After Phase 7, the testing phase, say whether to continue.

Phase 7 also contains a choice of its own. Claude asks whether the user would like to be guided through testing each component or would rather test the plugin alone. Choosing guidance means Claude walks through each component with specific test cases.

The workflow's quality standards offer a yardstick for the later decisions, since every component is required to meet them:

- It follows plugin-dev's patterns.
- Its naming conventions are correct.
- Its trigger conditions are strong, if it is a skill or an agent.
- It comes with working examples.
- It is properly documented.
- It has been validated with utilities.
- It has been tested in Claude Code.